"It starts, prints nothing and quits," a developer says of her podcast show-notes assistant. She launches her tool handler on a session that finished an episode yesterday, planning to submit the new transcript a moment later, but the handler is gone by then.

Her handler is the Python reference custom tool loop for Claude Managed Agents (beta), the loop that answers calls to tools her own code runs, and it is behaving as designed. When it starts, it reads the session's history. If the last turn in that history is already over, the loop ends immediately. Yesterday's finished turn was the last thing it found.

The fix is a matter of order: send the `user.message` event, which holds the new request, through `client.beta.sessions.events.send`, and only then start the loop. The simple streaming loop has the opposite rule, with the stream opened before the message.